**Q: I set my own paging keys for lists in Claude Code. They work in `/skills`, but I can't count on them in other menus. Which lists actually follow my bindings?**

It depends on the kind of list. List panels such as `/skills`, `/mcp` and `/tasks` honor your custom bindings for all four jump actions in the `Select` context: `select:pageUp`, `select:pageDown`, `select:first` and `select:last`.

Most other lists apply your `select:first` and `select:last` bindings, and you page through their options with the PageUp and PageDown keys.

Older versions differed. Before v2.1.280, those other lists ignored Home, End and your `select:first` and `select:last` bindings, and before v2.1.283 the `/mcp` tool list paged with fixed PageUp and PageDown keys.